**Q: What goes into a compliance matrix, per Anthropic's grant-rfp-writer skill?**

The drafting reference for grant-rfp-writer, a skill in Anthropic's Small Business plugin, defines the compliance matrix as the checklist the submission is validated against. Its contents are extracted from the solicitation, the document that requests proposals:

- Every required section, in the order the solicitation names them
- Page limits, both per section and overall
- Format constraints: font, size, margins, line spacing, file type and file size
- Every required form, certification and attachment
- The evaluation criteria with their point values
- The question deadline, the submission deadline with its time zone, and the submission method